Translating one line of dialogue is the usual job at a game-localization studio, but now and then its agent pulls in a whole script for consistency. The developer averages prompt length across all requests, gets a small number, and cannot explain the Claude Haiku 5.5 invoice.

The average hides long context pricing: on Claude Haiku 5.5, prompts over 100,000 tokens pay higher prices. The useful check is to count the requests above that line and total their cost separately.

Anthropic's 79-task Claude Managed Agents test (October 7, 2026) shows how lopsided the split can be. About 5% of Claude Haiku 5.5's requests exceeded 100,000 tokens, and they carried 73% of its cost. As a result, token cost fell about 75% from Claude Haiku 4.5, although token prices fell by up to 90%. For the studio, the whole-script requests are the first place to trim unneeded tokens.